# Design Note: One Launch, Several Deliverables in Claude

**Situation.** A freelancer on the Pro plan, with the design, deck and doc experiences turned on, needs a brief, a pitch deck and a branded one-pager. On Team or Enterprise, an admin would also have had to turn these experiences on. Each piece is an artifact, an output Claude builds in a window beside the chat.

**Decision: use a single conversation.** Claude Docs, Claude Slides and Claude Design work together, so each deliverable can come from the previous one. After the brief is written, "turn this doc into a deck" produces the slides, and "make a one-pager from this deck" produces the handout.

**Decision: finish the one-pager on the canvas.** Claude Design handles visual work on paid plans, including one-pagers, landing pages, product mockups and interface prototypes. With the freelancer's design system brought in, drafts arrive in the right brand. Small layout fixes are made by dragging, resizing and aligning elements directly, on desktop or web.

**Decision: publish the design and the deck.** Pro and Max offer a choice between keeping an artifact private and sharing it with anyone who has the link, and a design or deck can be published as a public artifact. The conversation behind it is not made public. On Free, the options are to copy, download or publish for viewing by link.

**Decision: export what must leave Claude.** Formats follow the artifact type:

- Doc: Google Docs or .docx
- Deck: .pptx or .pdf
- Design: .pptx, .pdf or .html

Copying or downloading from the artifact window works for any artifact.